**I keep seeing "Description-Discernment loop" in Claude Academy's Teaching AI Fluency course. Isn't that just a fancy name for writing one really good prompt?**

No, it points the other way. In Teaching AI Fluency, the Description-Discernment loop shifts AI interaction from issuing commands to holding conversations. A single well-crafted prompt is not the goal. Students learn to sustain an exchange over many turns, and those turns accumulate shared context and understanding between the student and the AI. That growing context is what builds a cognitive environment, the setting in which a human and an AI can work together effectively. If your students fire off one instruction and leave, they have not yet entered the loop.